When you want only the federation rules tied to one federation issuer, the Claude API can do the filtering for you. Call List Federation Rules at `GET /v1/organizations/federation_rules` and put the issuer's ID, a string, in the `issuer_id` query parameter. The filter is optional. Archived rules remain excluded unless `include_archived=true` is also sent. The endpoint takes an OAuth access token with the `org:admin` scope and rejects Admin API keys.